**Q: What design principles was the scientific-problem-selection skill built on?**

A: This skill in Anthropic's Bio-Research plugin lists seven:

1. **Conversational entry** meets users where they are with three clear starting points.
2. **Thoughtful interaction** means asking clarifying questions, and low confidence prompts additional input.
3. **Literature integration** uses PubMed searches at strategic points for validation.
4. **Concrete outputs** means every component skill produces tangible 1-2 page documents.
5. **Building specificity** lets detail emerge progressively through targeted questions.
6. **Flexibility** allows the skills to work independently, sequentially or iteratively.
7. **Scientific rigor** asks that claims about generality and feasibility be evidence-based.